The cost levers on Claude Platform have a recommended order, which Anthropic gives as follows:

1. Prompt caching
2. 1-hour cache duration
3. Input trimming
4. Tool search
5. Data files through code execution
6. Batch API
7. Prompt audit against the current model
8. Model upgrade
9. Lower effort
10. Re-running failures at higher effort
11. Asking for shorter answers
12. Raising `max_tokens`
13. Advisor
14. Orchestrator
15. Fast mode

A lever is a setting or design change that shifts cost, quality or latency.